`--prune` is a flag on the Claude Code command `claude plugin uninstall`. Besides removing the named plugin, it removes auto-installed dependencies that no remaining plugin needs. Pruning asks for confirmation, and `-y, --yes` skips that prompt. When stdin or stdout isn't a TTY, `-y` is required with `--prune`. The flag can't be combined with `--json`.

```bash
claude plugin uninstall formatter@my-marketplace --prune -y
```